Any HTTP method works, but only over HTTPS on port 443: that is the baseline for a Bundle credential added through the beta Claude Tag API (Claude Enterprise organizations only). The request's host and path must also satisfy `allowed_hosts` and `path_prefixes`. To cover a domain plus its subdomains, list `example.com` beside `*.example.com`, as the wildcard skips the bare domain and a plain entry matches only itself. An accepted host is no guarantee: requests outside domain entries' coverage, such as GitHub calls and fetch tool calls in an Anthropic-hosted environment, stay uncredentialed.